**Why Sentry asks for approval a second time**

Scheduled Claude Managed Agents sessions must have their own Sentry credential in an Anthropic vault, and they cannot borrow the one used by the Claude Code Sentry plugin, since Claude Code keeps that OAuth session to itself. A user who has already signed in for the plugin therefore meets a second browser authorization during `./agents/setup.sh`. That is normal, and it brings the total to two authorizations in the guided setup of the Sentry triage quickstart in anthropics/claude-quickstarts.